Entries in `deniedModels`, the list that turns off Claude models in Claude Desktop on third-party (3P) 20.10192.0 or later, differ in how much they cover:

* A family name (`opus`, `sonnet`, `haiku`, or `fable`) turns off every model of that family, later ones included.
* An ID with a full version, such as `claude-opus-5-5`, turns off that version with any date or provider prefix in its ID.
* An ID with only the main version, such as `claude-opus-5`, turns off every 5.x version of that model family.